**Q: Claude Tag metrics in the org Analytics API: per user, per day, like the other products?**

Yes, with one qualifier. In the Claude platform's organization Analytics API, the `AnalyticsClaudeTagMetrics` object gives Claude Tag activity metrics for a single linked user on a given day. The time span matches other per-user objects such as `AnalyticsChatMetrics` for Claude.ai and `AnalyticsCoworkMetrics` for Cowork, which also cover one day. The difference is in who is measured: those objects are defined for "a single user", while the Claude Tag object is defined for "a single linked user".